Team rows that add up to more than the whole organization used are not an error in the legacy Claude Enterprise usage report. Someone who belongs to two RBAC groups has all of their usage counted under both, with nothing divided between them. For an accurate organization-wide figure, repeat the request with `group_by[]` removed instead of summing the teams. This any-membership rule applies when the Claude API's `GET /v1/organizations/analytics/usage_report`, called with a `read:analytics` key, is grouped by `rbac_group_id`.